Under Deno, the proxy address for the Anthropic TypeScript SDK belongs to an HTTP client object rather than sitting directly in the SDK's options. That object is configured with `{ proxy: { url } }` and then passed as `client` within `fetchOptions`. The function that produces it is `Deno.createHttpClient`, and the SDK import uses the specifier `npm:@anthropic-ai/sdk`.

```typescript
import Anthropic from "npm:@anthropic-ai/sdk";

const httpClient = Deno.createHttpClient({ proxy: { url: "http://localhost:8888" } });
const client = new Anthropic({ fetchOptions: { client: httpClient } });
```